Resources and prompts from a connected remote MCP (Model Context Protocol) server can be included in a Claude conversation, where the resources supply context and information from external tools. They are picked from an attachment menu. That menu shows up on hovering over "Connectors" and then over an entry such as "Add to Example Remote Server". The path begins with a click at the bottom-left of the message input area, on "Add files, connectors, and more /".